**Work that outgrows a single agent loop**

Two signs indicate that a Claude Managed Agents (beta) task should not run as one long single-threaded loop. One is that the task divides into parts that do not depend on each other, such as investigating a list of items and summarizing them afterward, or going through many records, files or research sources. The other is that one part involves enough reading to use up the agent's context. Either sign points to a multiagent session, in which a coordinator agent hands those parts to subagents.